**The proxy log check after recreating Claude Enterprise tunnel containers**

The proxy log check confirms that the proxy of a Claude Enterprise MCP tunnel on Docker Compose came up after a change: the log must show `mcp-proxy listening`. Without that line, run `docker compose stop tunnel-client` so that the host takes no requests, correct the error, and repeat this full command:

```bash
docker compose stop tunnel-client &&
  docker compose up -d --force-recreate mcp-proxy tunnel-client &&
  sleep 5 && docker compose logs mcp-proxy
```